# Questions and Answers on Debugging a Zoom App Locally

These answers come from the Zoom Apps SDK Debugging Guide in the Zoom plugin for Claude, published in Anthropic's knowledge-work-plugins repository.

**What does a normal development loop look like?**
One terminal runs `npm run dev`, and another runs `ngrok http 3000` to open an HTTPS tunnel to the local server. Copy the ngrok URL, update the Zoom Marketplace URLs if it changed, open the Zoom client, and click the app in the sidebar or during a meeting. Request logs are in ngrok's local request inspector.

**Can the ngrok address be kept from changing?**
Free ngrok URLs change on every restart. The guide suggests ngrok's paid plan, listed at $8 per month, for a stable subdomain like `https://myapp.ngrok.io`.

**Which entries go in the Domain Allow List?**
Enter the ngrok host with no protocol, as in `xxxxx.ngrok.io`. An app that uses the CDN also lists `appssdk.zoom.us`.

**Which scope is the minimum?**
`zoomapp:inmeeting` is the minimum required, and it is set on the Scopes tab in Marketplace.

**How are DevTools opened on Windows?**
The Zoom client's embedded browser supports DevTools. With the Zoom App open, right-click inside the app panel and choose "Inspect Element" if the option is available.

**Is there another route to DevTools?**
Remote debugging is the alternative: launch Zoom with a remote debugging flag, visit `chrome://inspect` in Chrome and locate the app's WebView. DevTools are not supported on every surface, and their availability varies with the Zoom client's version and settings.